**Manual mode in `claude -p`**

Manual mode is the permission mode that a non-interactive Claude Code run (`claude -p`) starts in when nothing sets a permission mode, with Claude Code v2.1.302 or later. In a Manual mode `claude -p` run, a tool call that needs approval is denied unless something approves it. Examples of such approvers are a `PermissionRequest` hook and a tool passed with `--permission-prompt-tool`.